**What `is_error: true` signals to Claude in a bash session**

On the Claude API, `is_error` set to `true` marks a bash tool call as failed. The bash tool (`bash_20250124`) is a client tool: Claude names a command in a `tool_use` block, and your application runs it and answers with a `tool_result` block. The flag belongs on that answer in two situations, when the command itself fails and when the bash session breaks. The error message describing what occurred goes in the same block's `content`, so Claude receives both the explanation and the failure marker.